Claude Tag follows the whole Slack thread it is working in. Claude, a member of the workspace, reads every reply posted in that thread, and a new tag is not required. To give Claude more context or to steer it in a different direction, simply reply in the same thread.